**Q: Claude Desktop looks different since the update at work, with new colors and icons, and I can't see the steps Claude is taking in Cowork anymore. Where did they go?**

**A:** The steps are still there, just collapsed. In third-party (3P) deployments, Claude Desktop v4.16336.0 (2026-11-03) updated the app to the new Claude look, with new colors, icons and type. In Cowork and Chat, the same release placed Claude's steps and progress notes behind one status row. Click that row and it opens to show them.